A team whose bugs are logged in Sentry may want Claude, working in Claude Code, to find those bugs and fix them automatically. Claude Code reaches external services like Sentry through Model Context Protocol (MCP) servers, which extend what Claude can do. The existing server that fits this bug discovery and repair job is sentry-mcp.